Sale & Profit Check for Etsy is a plugin listed in the Claude marketplace. It lets an Etsy seller check profit before running a sale. The seller enters a discount, and the plugin shows what each listing earns after Etsy fees and the seller's own costs. It also shows which listings would lose money at that discount and how far the discount can go.